**Q: I'm writing eval questions for an MCP server and one asks for every repository whose main language is Python. Why would a list be a problem as the answer?**

A list is hard to check. The MCP Server Evaluation Guide in Anthropic's mcp-builder skill gives this as a poor question with an ambiguous answer format:

```xml
<qa_pair>
   <question>List all the repositories that have Python as their primary language.</question>
   <answer>repo1, repo2, repo3, data-pipeline, ml-tools</answer>
</qa_pair>
```

The items could come back in any order, and the LLM might write them as a JSON array, separate them with commas, or put each on its own line. Direct string comparison struggles to verify any of those. The guide says it is better to ask for a specific aggregate, such as a count, or a superlative, such as most stars.